An Excel model with working formulas, a Word memo or a PowerPoint deck calls for the Microsoft 365 connector in Claude Cowork. Spreadsheets to read and write, slides to generate and supporting docs stored in Drive point to the Google Drive connector. For general ledger (GL) detail, accounts payable (AP) aging and trial balances taken directly from the system of record, a finance team uses the NetSuite connector.